**Q: I'm about to write a mapping table to merge "Atlassian MCP server" and "mcp-atlassian" in my connector usage report. Do I really have to dedupe names like these myself?**

Not for that case. The Claude API's Get Connector Usage endpoint, `GET /v1/organizations/analytics/connectors`, normalizes connector names from their various sources before returning them. "Atlassian MCP server" and "mcp-atlassian" both appear as "atlassian".

One wrinkle remains: some rows carry an opaque connector id in `connector_name` instead of a readable name, and `connector_display_name` holds the resolved name for those rows. The same connector's claude.ai usage can appear under a separate row with a readable name. The endpoint is available to Claude Enterprise organizations and needs an API key with the `read:analytics` scope.